The full Activity Feed, meaning the Compliance API's `GET /v1/compliance/activities` read with no filter that excludes Security posture activities, widens which activity types an integration receives. It does nothing about timing. An `org_security_control_attestation_updated` activity can become queryable after the usual 1-minute indexing lag, carrying a `created_at` already in the past. When the integration asks only for activities newer than those it has read, whether through a cursor or an advancing `created_at.gte`, that late activity sits behind its position and is never read.